A consultant sets up the same inventory-counting agent for three bakery chains, each with its own GKE cluster. She has been copying one configuration file between them and wants to know which part depends on how a cluster resolves names.

For self-hosted Claude Managed Agents, two DNS setups call for an extra line in `cma-values.yaml`, the values file of the sandboxes Helm chart. A cluster on Cloud DNS for GKE, which Autopilot clusters use, needs:

```yaml
gke: {dns: cloudDns}
```

A cluster running NodeLocal DNSCache needs a different value plus an address:

```yaml
gke: {dns: nodeLocalCache, kubeDnsUpstreamIP: <address>}
```

The address is the clusterIP of the `kube-dns-upstream` Service in the `kube-system` namespace, so she runs this against each such cluster:

```bash
kubectl -n kube-system get svc kube-dns-upstream -o jsonpath='{.spec.clusterIP}'
```

She adds the matching line before installing the chart.